Claude Code can stop suggesting language server plugins even though you never turned the suggestions off. Each offer left unanswered for 30 seconds is closed and counted as ignored, and the tally persists across sessions. On reaching five, Claude Code behaves as if you had selected **Disable all LSP recommendations** and recommends no more code intelligence plugins for any language. The offers being counted are **LSP plugin recommendation** dialogs.